An enterprise architect at a manufacturing company is sketching a Zoom system that provisions and configures on a fixed basis, takes in events, and also serves AI agents. Pattern C, the "Hybrid enterprise AI architecture," lays out the layers. It comes from the "APIs vs MCP Routing" guide in the partner-built Zoom plugin in Anthropic's knowledge-work-plugins repository, and it assigns work to skills as follows:

1. `zoom-rest-api` handles provisioning, policy/configuration, and scheduled ingestion jobs.
2. `zoom-webhooks` or `zoom-websockets` handles event ingestion.
3. `zoom-mcp` exposes curated higher-level tools for AI Companion or external agents.

The guide recommends both Zoom APIs and Zoom MCP for enterprise AI systems that need a stable automation core and an adaptive AI layer. In this design the REST API supplies the core, and MCP, where an agent chooses tools according to context, supplies the AI layer.